**What's inside `match` on a federation rule returned by the Claude API?**

The example response for the List Federation Rules endpoint (`GET /v1/organizations/federation_rules`, beta organization API) shows four fields in a rule's `match` object: `audience`, `claims`, `condition` and `subject_prefix`. With placeholder values, it looks like this:

```json
"match": {
  "audience": "audience",
  "claims": {
    "foo": "string"
  },
  "condition": "condition",
  "subject_prefix": "subject_prefix"
}
```

In that example, `claims` is the only nested value, an object whose values are strings. The other three fields appear as plain strings.